A developer building an MCP server for a staff directory is tired of assembling each person's record into a text string by hand. He asks whether a tool can return a record with named fields.

According to the Python guide in Anthropic's mcp-builder skill, FastMCP (the MCP Python SDK's high-level framework) supports return types beyond strings. With a `TypedDict` return type, FastMCP handles serialization:

```python
class UserData(TypedDict):
    id: str
    name: str
    email: str

@mcp.tool()
async def get_user_typed(user_id: str) -> UserData:
    return {"id": user_id, "name": "John Doe", "email": "john@example.com"}
```

For complex validation, the guide uses a Pydantic `BaseModel` as the return type, and the schema is generated automatically:

```python
class DetailedUser(BaseModel):
    id: str
    name: str
    email: str
    created_at: datetime
    metadata: Dict[str, Any]

@mcp.tool()
async def get_user_detailed(user_id: str) -> DetailedUser:
    user = await fetch_user(user_id)
    return DetailedUser(**user)
```

The directory developer can pick either form, depending on how much validation his records need.